A developer at a wedding-photography marketplace runs `openssl` on a certificate and gets a label followed by uppercase pairs separated by colons. She starts editing the output by hand to identify the certificate authority (CA) behind her Claude Enterprise MCP tunnel.

The fingerprint commands already do that cleanup. All three versions (Helm, Docker Compose and your own server certificate) feed the CA certificate to `openssl x509 -noout -fingerprint -sha256` and end with the same pipeline:

```bash
cut -d= -f2 | tr -d : | tr A-F a-f
```

`cut -d= -f2` drops the label, `tr -d :` removes the colons, and `tr A-F a-f` lowercases the letters. What remains is 64 hexadecimal characters, which show which CA under **Certificates** on the tunnel's page belongs to the install. These commands are for release 3.0.0 or later; earlier releases get the fingerprint from the Anthropic account team.